**Running the observability agent with minimal code**

Asking about a repository's CI status does not require rewriting the Claude Agent SDK client setup and message loop each time. The Claude Cookbook's observability agent notebook of September 12, 2025 comes with a Python module, `observability_agent/agent.py`, that reduces the GitHub monitoring pattern to one import and one awaited call. The reusable function it exposes is `send_query`:

```python
from observability_agent.agent import send_query

result = await send_query(
    "Check the CI status for the last 2 runs in anthropics/claude-agent-sdk-python. Just do 3 tool calls, be efficient."
)
```